Two siblings both use Orla, the bookkeeping service at orla.finance. One runs a small furniture import business and pays many suppliers; the other keeps only household books. The importer wants Claude to tell her whether anything suspicious has been flagged about the companies she pays, and her brother asks whether he can do the same.

The Orla connector for Claude can read open fraud findings on the people a user pays, but with a condition: this applies only to business spaces with counterparty monitoring. If the importer's business space has counterparty monitoring, Claude can read the open findings on her suppliers through the connector. Her brother's household books do not qualify, since they are not a business space. Even for the importer, the access is for reading. Fraud verdicts are not offered through the connector at all.